**My Claude Managed Agents session needs more headroom. A coworker says to clear the budget and then set a fresh, bigger one. Good idea?**

No. The first step would make the second impossible. Sending `{"budget": null}` to `POST /v1/sessions/$SESSION_ID` is one-way: once a session's budget has been removed, it can never be re-added, and the session is left without a cap.

Raise the existing limit in a single step instead, by posting a larger `max_list_cost` to that same endpoint:

```json
{ "budget": { "type": "limit", "max_list_cost": { "amount": "4000", "currency": "USD" } } }
```

That moves the cap to $40.00 (the amount is in cents) and keeps a hard limit in force. The new value must exceed the list cost consumed so far. This applies to the `managed-agents-2026-04-01` beta.